**Q: OS detection in a distributed Claude Code slash command. How?**

Switch on the output of `uname`. The marketplace-considerations reference of the command-development skill, part of the plugin-dev plugin in anthropics/claude-plugins-official, shows a cross-platform command whose YAML frontmatter sets `allowed-tools: Bash(*)` and whose body contains this block:

```bash
case "$(uname)" in
  Darwin*)  PLATFORM="macOS" ;;
  Linux*)   PLATFORM="Linux" ;;
  MINGW*|MSYS*|CYGWIN*) PLATFORM="Windows" ;;
  *)        PLATFORM="Unknown" ;;
esac
```

Output beginning with `Darwin` maps to macOS and output beginning with `Linux` maps to Linux. Three prefixes, `MINGW`, `MSYS` and `CYGWIN`, all map to Windows. The final `*` pattern catches anything else and labels it Unknown. The example then prints the platform and adjusts its behavior based on `$PLATFORM`.